After an elevator-maintenance firm switched its screening from letting failed checks through to stopping them, the developer's chart of slow-server incidents went flat. The server had not become faster.

His chart counts Activity Feed entries from Inference hooks, the Claude Enterprise feature that asks the firm's AI security server for a verdict before Claude processes a request. A request that got no verdict is logged individually only while **Enforce verdicts** is on and **Mode** is **Allow the request**. Under **Block the request**, which he had just chosen, and under **Shadow mode**, failed requests get no entry of their own.

His older entries each carry one of three reasons:

| Reason | Meaning |
| --- | --- |
| `endpoint_timeout` | The server timed out |
| `endpoint_error` | Any other problem calling the server |
| `internal_error` | The failure was on Anthropic's side |